A finance manager at a software company has to decide how to split next quarter's ad budget. The exports he received from each platform cover different date ranges and highlight different measures, so he can't compare them fairly.

According to its listing in the Claude marketplace, the Opus Growth plugin puts accounts side by side over the same dates and the same metric. The listing names six platforms for this comparison: Google Ads, Meta Ads, TikTok Ads, LinkedIn Ads, Microsoft Advertising and ChatGPT Ads. With the period and the measure held equal across accounts, the mismatch in his exports goes away. Apple Ads, Snapchat Ads and Reddit Ads, which Opus Growth lists among the platforms it manages, are not named for the side-by-side view.